**The `[1m]` suffix on newer models in Microsoft Foundry**

The `[1m]` suffix, appended to a deployment name to reach the 1M token context window, is optional for several models in Claude Code on Microsoft Foundry. Fable models, Sonnet 5 and later, Haiku 5.5, and Opus 4.7 and later use the 1M window by default, so the suffix can be left off a deployment name that Claude Code can match to its model. Before Claude Code v2.1.287, the Fable models and Opus 4.7 and later needed the suffix on Foundry and ran with a 200K window by default without it.